The cold-start interview of the employment-legal plugin, published in Anthropic's claude-for-legal repository, asks for an existing document before it poses any questions about the footprint, meaning the places where the company has employees. It accepts a jurisdiction table, a state-by-state coverage memo, or a list of active employee locations from the HR information system (HRIS), pasted or shared by file path, and Claude is told to extract the footprint from it. That footprint feeds /wage-hour-qa, /worker-classification, /hiring-review, /termination-review and /policy-drafting, because wage-hour questions, classification checks and handbook supplements all branch on jurisdiction.